**`AGENTS.md` support in Claude Code**

`AGENTS.md` is an instruction file that Claude Code can read as a repository's project instructions. A repository already set up for other coding agents therefore works without adding a `CLAUDE.md`, an import, or a setting. By default this applies when no `CLAUDE.md` or `CLAUDE.local.md` exists in the working directory or above it. Direct reading requires Claude Code v2.1.277 or later. Some sessions cannot read `AGENTS.md`, and in those the file should be imported from a `CLAUDE.md` instead.